**Can I control the logic that decides which tools Claude gets to load, or is that always done on Anthropic's side?**

You can control it with a custom tool search implementation on the Claude API. You define an ordinary tool, run whatever search logic you like when Claude calls it (embeddings or semantic search, for example), and return `tool_reference` blocks naming the tools you picked. The API expands those references into full tool definitions the same way it does for built-in search. This approach fits when neither built-in variant provides the method you need: the regex variant matches Python `re.search()` patterns, and the BM25 variant takes natural language queries. Every tool you reference still needs a definition in the top-level `tools` parameter.